# Questions and Answers: The Zoom Plugin's Granular Scopes File

**What is `granular-scopes.md`?**
It is a reference file in the OAuth skill of the Zoom plugin, found under `partner-built/zoom-plugin` in Anthropic's knowledge-work-plugins GitHub repository. Its tables match Zoom API endpoints to granular OAuth scopes, which are permission strings such as `zoom_rooms:write:tag:admin`.

**Where do its values come from?**
The file attributes them to Zoom's developer documentation at developers.zoom.us/docs/integrations/oauth-scopes-granular/.

**Which scopes manage Zoom Rooms tags?**
"Create a new Zoom Rooms Tag" uses `zoom_rooms:write:tag:admin`, "Edit Tag" uses `zoom_rooms:update:tag:admin`, and "Delete Tag" uses `zoom_rooms:delete:tag:admin`. "List all Zoom Room Tags" uses `zoom_rooms:read:list_tags:admin`.

**Is there a `:master` version of the tag scopes?**
The file lists none. Every endpoint in the Zoom Rooms Tags group has an `:admin` scope only.

**Which scopes cover availability in Zoom Scheduler?**
Five endpoints have five scopes. Inserting availability takes `scheduler:write:availability`, patching it takes `scheduler:update:availability`, and removing it takes `scheduler:delete:availability`. On the read side, "Get availability" takes `scheduler:read:availability` and "List availability" takes `scheduler:read:list_availability`. Each one is also offered with an `:admin` suffix.

**What does the Scheduler "Single use link" endpoint use?**
It is a write operation, listed with `scheduler:write:single_use_link` and `scheduler:write:single_use_link:admin`.

**And "Create shares"?**
That endpoint is also a write, and its resource name is singular: `scheduler:write:share` or `scheduler:write:share:admin`.